**If I `break` out of a streaming loop in the Anthropic Ruby SDK, the HTTP stream stays open in the background, right? I assumed I'd leak a connection.**

No, `break` cancels it. With the `MessageStream` returned by `client.messages.stream`, the underlying HTTP stream is cancelled in two situations: when the stream's events are exhausted, and when you call `break` while consuming it. You can also end it prematurely yourself with `stream.close`, which aborts the request. With `anthropic` as your client, this loop stops at the first finished content block, and the HTTP stream is cancelled:

```ruby
stream = anthropic.messages.stream(
  max_tokens: 1024,
  messages: [{role: :user, content: "Say hello there!"}],
  model: :"claude-sonnet-5-6"
)

stream.each do |event|
  break if event.is_a?(Anthropic::Streaming::ContentBlockStopEvent)
end
```

Call `stream.close` when you want to abort explicitly instead.